Any state a commerce conversation can reach can be constructed directly, because a stateless API makes the agent's output depend on the system prompt, tools, and messages array. A test can therefore set up that state, add the user's message, and let the agent continue. Grading targets the outcome: final state, rendered response, and the last write's arguments. Scoring the route the agent followed is discouraged in most cases, since those test cases turn out brittle and restricting. Anthropic's September 2, 2026 commerce agents guide calls this evaluating snapshots rather than conversations.